# Pairing Session: The Java Import That Wouldn't Resolve

Two developers were extending a Java service that calls the Claude API through the Java SDK. It already caught the monthly spend cap error and needed a branch for a second error code.

**Priya:** Our existing branch catches `com.anthropic.models.EnforcedSpendLimitReachedException`, the class for `enforced_spend_limit_reached`. I assumed the new code's class would be in `com.anthropic.models` too, and the import fails.

**Marek:** That package holds this class, but classes for other codes might live in other namespaces. Each class is named after its code, so search the SDK's source for the class name.

**Priya:** How do I confirm the exact name?

**Marek:** Read the doc comment on the method we call. It lists the class or constant for every code that the method can return. For all the codes the API defines, open `ErrorDetails` in the API reference.

**Priya:** Our Python team writes `anthropic.EnforcedSpendLimitReachedError`. Why does ours end differently?

**Marek:** The suffix depends on the SDK. Python, TypeScript (`Anthropic.EnforcedSpendLimitReachedError`) and Ruby (`Anthropic::EnforcedSpendLimitReachedError`) end this name in `Error`. Java uses `Exception`, as do PHP (`Anthropic\EnforcedSpendLimitReachedException`) and C# (`Anthropic.Models.AnthropicEnforcedSpendLimitReachedException`).

**Priya:** Found it. Can the new branch go at the bottom?

**Marek:** No, it goes above every broader branch, or the broader one catches the error first.

**Priya:** One more thing. When my branch runs, is the SDK still going to try again?

**Marek:** It isn't. Whatever retries the SDK performs on its own have failed by the time the exception reaches us.